**Why are `params` and `reply` both `mut` in Rust tool-use code?**

*Reviewing a colleague's PR that uses the Anthropic Rust SDK. The mutability and the `&params` borrow look deliberate. What's the shape here?*

Both variables get reassigned on every round of the tool loop. Starting from `let mut params`, the code sends by reference and keeps going while the stop reason says Claude wants a tool:

```rust
let mut reply = client.messages().create(&params).await?;
while reply.stop_reason == Some(StopReason::ToolUse) {
    let results = reply
        .tool_uses()
        .map(|call| {
            let GetWeather { city } = call.parse_input()?;
            Ok(call.result(format!("It's sunny in {city}")))
        })
        .collect::<anthropic::Result<Vec<_>>>()?;
    params = params
        .add_message(reply)
        .add_message(MessageParam::user(results));
    reply = client.messages().create(&params).await?;
}
```

`GetWeather` is the tool's input struct, with a `city: String` field. Check the order in review: Claude's reply is added first, and the tool results follow as a user message. The SDK is in beta.